**Lab exercise: ordering the runs in a Claude API effort sweep**

*Setup.* You have three sample requests, A, B and C, that share a cached prompt prefix. You want to compare two values of `output_config.effort`, the Claude API setting that scales thinking and tool-call depth on models that expose it. Two schedules are proposed.

```text
Schedule 1, one session:   A low, A medium, B low, B medium, C low, C medium
Schedule 2, two sessions:  [A low, B low, C low]  [A medium, B medium, C medium]
```

*Task 1: choose a schedule.* Schedule 2 is correct. Changing top-level effort in the middle of a session invalidates the prompt cache and distorts the comparison, and Schedule 1 does that repeatedly. Schedule 2 gives each level a session of its own, finishes the sample at one setting before starting the next, and repeats the same order, which keeps cache reads comparable.

*Task 2: list what may vary between the two sessions.* Only the effort value may vary. The model is the same throughout, and the requests match byte for byte in everything else.

*Task 3: after Schedule 2, the cache meters still differ materially between the two levels. What do you report?* State the discrepancy openly, and base the cost comparison more heavily on output-side cost.

*Task 4: on a larger sample, run once, `medium` passes one more task than `low`, and the mean costs are a few cents apart. Which level wins?* Neither has won yet. Gaps of a task or two, or of cents, fall within single-run noise. Offer repeat trials at `low` and `medium`, and say what those trials will cost.